The `/law-student:customize` skill, part of the law-student plugin in Anthropic's claude-for-legal repository, lays out five steps for Claude. First it reads the config. Second it shows the customizable map, a grouped list of the study profile with a one-line summary of each current value. Third it asks what the user wants to change, and fourth it makes that change. The fifth step is a close that says the next output will reflect the change and that the command can be run anytime.